Ines supports a farm cooperative's internal tools. Her Go weather fetcher sometimes fails, and it reports only "failed", so she can't tell a network problem from a rejected request.

The `makeNWSRequest` helper in the Model Context Protocol (MCP) weather server for Go, which fetches National Weather Service data, separates four cases. Three wrap the underlying cause with `%w`: `failed to create request: %w`, `failed to make request to %s: %w` (which includes the URL) and `failed to decode response: %w`. The fourth covers any status other than `http.StatusOK`, where `resp` is the HTTP response:

```go
if resp.StatusCode != http.StatusOK {
	body, _ := io.ReadAll(resp.Body)
	return nil, fmt.Errorf("HTTP error %d: %s", resp.StatusCode, string(body))
}
```

That error carries both the status code and the response body. In all four cases the helper returns `nil` for the result, so Ines can read the message and see which step failed.